`anthropic-beta: managed-agents-2026-04-01` is the HTTP header that a raw request must carry when it lists files filtered by `scope_id`. That filter narrows a Files API listing to one session of Claude Managed Agents, a beta feature. Other Files API requests need no beta header, but a session-scoped listing over raw HTTP must include this line:

```
anthropic-beta: managed-agents-2026-04-01
```